Marcus maintains a nightly script that calls Claude Code with `-p` (non-interactive mode) in auto mode and saves only standard output to a log. One morning the job has failed and the log doesn't say why.

One possible cause is auto mode stopping the turn after repeated responses without a safety verdict from server-side classifier review. The stop message begins `Auto mode is unavailable — the server returned no safety verdict`, and where it lands depends on the session:

- In a non-interactive `-p` run, the run ends and reports an execution error. With the default text output, the message is printed on stderr.
- In an interactive session, it shows up as a warning in the transcript, and the turn ends.

Because Marcus uses the default text output, he needs to capture stderr in his log as well to see that message.